**Last I heard you had to go through sales to get HIPAA access for the Claude API. Still true?**

There are two routes to HIPAA-ready Claude API access, and one is self-serve. An eligible organization that accepts Anthropic's standard Business Associate Agreement (BAA) can review it, execute it, and enable HIPAA readiness directly in the Claude Console. If your organization needs negotiated terms in its BAA, you work with your account team instead, and Anthropic executes the agreement and enables HIPAA readiness. The self-serve option isn't offered to organizations with a zero data retention arrangement.